# Decision guide: picking an MCP transport in the Claude Agent SDK

The Model Context Protocol (MCP) is an open standard that connects AI agents to external tools and data sources. An agent built with the Claude Agent SDK, in TypeScript or Python, can talk to an MCP server over several transports. When the server comes from someone else, its documentation tells you which transport it supports.

| What you have | Transport to use |
| :- | :- |
| A command to run, like `npx @modelcontextprotocol/server-filesystem` | stdio |
| A URL | HTTP or SSE |
| Tools that you are writing yourself in code | SDK MCP server |

**You were given a command.** Choose stdio. A stdio server is a local process that exchanges messages over stdin and stdout, which makes it the transport for MCP servers that you run on the same machine.

**You were given a URL.** Choose HTTP or SSE, the transports for cloud-hosted MCP servers and remote APIs. The configuration carries the server's `url` and a `type`. Write `type: "sse"` when the server uses SSE and `type: "http"` when it uses the streamable HTTP transport. The server's documentation says which one it supports.

**The tools are your own.** Choose an SDK MCP server. With this option the custom tools are defined directly in your application code, so you have no separate server process to run. One timing detail applies: if an `initialize` control request registers the SDK MCP server, that server starts connecting as soon as Claude Code processes the request.

Whichever row fits, Claude can see an MCP server's tools but cannot call them until you grant permission, for example by listing their names in `allowedTools`.